# Worked example: a bug fix in a worktree with Claude Code 2.1.286

A developer on Windows fixes a bug in a git worktree, using Claude Code 2.1.286 (September 30, 2026). The project's skills include one named `verify`.

**1. Editing the prompt.** The developer has typed a long request, and the cursor sits on its twelfth line. Pressing Ctrl+G opens the external editor. This developer's editor takes a line number, so it opens on line twelve. Version 2.1.286 introduced that jump for editors that take a line number.

**2. Approving actions.** Five permission requests stack up. After the first is answered, the prompt reads "2 of 5". The count was added in this release for the case where several requests are waiting.

**3. Committing.** The fix changes application code. The release improved commit guidance so that, when project or user skills include one called `verify`, Claude is told to run it right before committing. That guidance applies to this commit.

**4. A second commit.** The developer then asks for a commit that touches only documentation. Docs-only commits are an exception to the `verify` guidance, and so are tests-only commits.

**5. Cleaning up.** During the session, Claude Code started a server and a shell in the worktree. The developer runs `/exit` and chooses Remove worktree. In 2.1.286 the order of operations changed: Claude Code first stops the servers and shells it started there, and the removal runs afterward. On Windows, those running processes could keep the folder from being deleted.